**Writing the egress host list on a gateway or an older version**

Administrators whose Claude Desktop on third-party (3P) deployment runs on a Claude apps gateway need to rename one key when they copy an example security profile. The same rename is needed when devices run a version older than Claude Desktop 19.28495.0. In those cases, a value such as the Restricted profile's `["*.example.corp"]` or the Locked down profile's `[]` goes under `coworkEgressAllowedHosts`, which is the earlier name of the key now called `allowedEgressHosts`.